An on-call lead wants two kinds of warning from Sentry: one driven by rules inside a single project, and one that fires when an aggregate number crosses a line. The Sentry API reference in the sentry-api skill of Anthropic's claude-tag-plugins repository describes these as two types of alert rule with separate endpoints.

Issue alerts are rule-based and per project. They are listed or created at `/api/0/projects/{org}/{project}/rules/`, and the body has `conditions[]`, `filters[]`, `actions[]`, `frequency` and `actionMatch`.

Metric alerts set a threshold on an aggregate and are scoped to the organization:

```
POST /api/0/organizations/{org}/alert-rules/
{"name","dataset","query","aggregate","timeWindow","thresholdType","triggers":[{"label","alertThreshold","actions":[...]}]}
```

For either type, appending `{rule_id}/` to the path addresses one rule for GET, PUT or DELETE.